Tasting notes go into a wine cellar app as prose and come out as machine-readable records. The existing OpenAI SDK code asks for generic JSON by setting `response_format` to `json_object`. Once the client points at the Claude API, each of those calls fails with a 400 error.

Anthropic's OpenAI SDK compatibility layer, which lets OpenAI client code call Claude for evaluation, accepts a single form of `response_format`: `json_schema` with `strict: true`. Every other value is refused with a 400 error, and that covers `text` as well as `json_object`. The fix is to write a schema for the record (grape, region, vintage), send it as `json_schema` and set `strict: true`. That schema is subject to the JSON Schema limitations of Claude's structured outputs feature. If a response ends with `finish_reason: "length"`, the JSON may be cut short or missing, so discard it and retry with a higher `max_tokens` or `max_completion_tokens`.